Zenity is a Claude Compliance API integration that automatically discovers and inventories all Claude agents, MCP (Model Context Protocol) servers, connected resources, and non-human identities. It maps their relationships and their security posture from the moment a session starts. The Compliance API lets security and compliance platforms monitor Claude activity and is available to Claude Enterprise plans and Claude Platform customers. Zenity has a setup guide for the integration.